**Limiting web search results to chosen domains**

To keep a Managed Agents agent on Amazon Bedrock searching within a known set of sites, a Terraform configuration names the permitted domains. A result then comes back only if its host matches a named domain or is a subdomain of one, so an entry of `example.com` also admits `docs.example.com`. In the `anthropic_beta_bedrock_agent` resource of the Anthropic Terraform provider, this list of strings is `web_search.allowed_domains`. A config that uses it cannot set `blocked_domains` as well.

```terraform
web_search = {
  allowed_domains = ["example.com"]
}
```